**Halfway through a Claude Haiku 5.5 session I'd like to add one more tool to the request. I'm not touching any messages, so the thinking blocks I send back are still fine, right?**

Not quite. A Claude Haiku 5.5 thinking block (the content block holding the model's reasoning) stays valid only while everything sent before it is unchanged. That covers three things: the `system` prompt, the `tools`, and every earlier message. Adding a tool changes `tools`, so it counts.

Treat these conversations as append-only: add new turns at the end and resend what came before exactly as it was. If something earlier does change, the request fails the prefix check on thinking blocks, which might or might not return a 400 error.